A principal investigator reads Claude's summary of a mouse study and stops at a reported peak protein level. She wants to see the original plot and the attached files before she cites it, and she expects to search Benchling by hand to find them.

Searching is unnecessary. When Claude works through the Benchling connector, it provides Benchling notebook URLs in a form like this:

```
benchling.com/entry/bfi_ZWJIMRJbt
```

Clicking through lets her review the original experiment protocols, attachments, results, and visualizations, which give full context beyond what appears in the summary.

To get the links with the answer, she includes "Link all my notebook entries and sources" in her request. The connector itself is added in Claude from Customize → Connectors by signing in with a Benchling account.